**ACCESS.md and access control in the Claude Code Telegram plugin**

ACCESS.md is the file in Anthropic's Telegram plugin for Claude Code that documents DM policies, groups, mention detection, delivery config, skill commands and the `access.json` schema. Access control in the plugin works with numeric Telegram user IDs, and a user can get their own from @userinfobot. The `ackReaction` setting accepts only emoji from Telegram's fixed whitelist.